"Why is my Claude cap $500 when my teammate's is higher?" a paralegal asks Daniel, the law firm's administrator. Daniel keeps a spreadsheet of exceptions he has granted, and he no longer trusts it.

The Claude Enterprise Admin API (public beta, Enterprise plans with usage credits enabled) answers this from the member's SpendSummary, the computed row holding their effective limit. Its `source` field names the scope in the hierarchy that the `amount` was resolved from, such as a seat tier. When `source` equals the row's `scope`, the member has a per-user override. The row's `spend_limit_id` is the ID of the SpendLimit that `source` resolved to, and Daniel can fetch that record with a key that has the `read:spend_limits` scope:

```bash
curl "https://api.anthropic.com/v1/organizations/spend_limits/spl_01XyZaBcDeFgHiJkLmNoPq" \
-H "x-api-key: $ANTHROPIC_ADMIN_KEY"
```

The endpoint pattern is `GET /v1/organizations/spend_limits/{spend_limit_id}`.